An operations director at a logistics firm has watched colleagues package their routines into skills for Claude, and she wants to know which ones people actually reach for. So far she has been sending round a monthly survey that half the staff ignore.

The Claude API reports this directly through the Get Skill Usage endpoint:

```
GET /v1/organizations/analytics/skills
```

The response holds usage metrics for each skill in the organization. Rows come back sorted by skill name unless another sort is requested, and long result sets are paged with a cursor. Two conditions apply before her team can call it: the organization must be on a Claude Enterprise plan, and the API key making the request must carry the `read:analytics` scope.